# Decision Guide: Choosing a Federation Path for Workloads That Call the Claude API

Anthropic's Workload Identity Federation (WIF) authenticates workloads to the Claude API with identity tokens. Three questions settle which path suits infrastructure that uses, or might use, the SPIFFE workload identity standard.

## Does the environment run SPIRE?

SPIRE is SPIFFE's open-source reference implementation. The SPIRE path applies wherever SPIRE Agent runs, which includes Kubernetes pods, virtual machines, and bare-metal hosts.

A Kubernetes cluster without SPIRE has another option. It can authenticate with the cluster's native projected service-account tokens, using WIF with Kubernetes.

## Is the SPIFFE issuer a different product?

Several commercial products issue SPIFFE-conformant identities. Anthropic federates with any of them that emits OIDC-compatible JWT-SVIDs, which are signed JWTs carrying the workload's identity. Follow the product's own documentation to set up its OIDC discovery endpoint and JWT-SVID retrieval, and make sure that it populates the `iss` and `iat` claims. From there, configuring Anthropic, acquiring and using the token, and scoping the federation rule follow the same steps as for SPIRE.

## How will Anthropic obtain the signing keys?

| Mode | What happens | What you provide |
|---|---|---|
| `discovery` | Anthropic reads an OIDC discovery document | A publicly reachable HTTPS URL |
| `inline` | You register the keys directly | The exported JSON Web Key Set (JWKS) |

With SPIRE, choosing `discovery` means deploying the OIDC Discovery Provider as a separate service alongside SPIRE Server, because a default install does not include it. If the trust domain has no publicly reachable discovery endpoint, export the JWKS and register it in `inline` mode.